`computer_toolset_20260801` is what a computer use application must adopt to run on Claude Sonnet 5.6. It replaces the `computer_20251124` tool, which Claude Sonnet 5.5 accepts on Amazon Bedrock and which Claude Sonnet 5.6 answers with a 400 error. Adopting the toolset involves two pieces of work: changing what the request declares, and updating the application's agent loop.